# Decision guide: which error should an MCP Streamable HTTP server return?

A server implementing the Model Context Protocol (MCP) Streamable HTTP transport, revision 2026-07-28, sometimes receives a well-formed request that it cannot serve. The version and the method are both visible in HTTP headers (`MCP-Protocol-Version` and `Mcp-Method`), because the transport mirrors chosen JSON-RPC body fields into headers. That mirroring exists so intermediaries, including gateways, load balancers and observability tools, can inspect and route a request while leaving the body unparsed.

| What the server lacks | HTTP status | JSON-RPC error |
| - | - | - |
| The requested protocol version | `400 Bad Request` | `UnsupportedProtocolVersionError`, listing supported versions |
| The requested RPC method | `404 Not Found` | Code `-32601` (`Method not found`) |

Both rows are MUST requirements.

**Does it matter why the version is unsupported?** No. A version the server does not recognize and a known version it deliberately declines both produce `400 Bad Request` with `UnsupportedProtocolVersionError`, and the error has to include the versions the server supports.

**Is a bare `404` enough for an unknown method?** No. The response must include the JSON-RPC error with code `-32601`. A legacy server using the older HTTP+SSE transport, which Streamable HTTP replaced in protocol version 2025-03-26, can also return `404` when it does not host the modern MCP endpoint. The error body lets a client tell a missing method on a modern server apart from that legacy case.